One assistant turn from Claude does not always correspond to one API request. If a response pauses and returns a resumption token, a further request resumes it, and the turn then consists of more than one request. This behavior comes from Resumable Messages, which is in beta on the Claude Messages API under the header `resumption-2026-10-08`. A developer estimating the cost of such a turn should consult the pricing documentation written for Resumable Messages, which describes billing for the requests that make up a turn.